If a single agent has trouble picking the right tools, if its system prompt holds conflicting instructions, if context bloat measurably degrades its performance, or if several tasks must run in parallel in fresh, disposable context windows, then subagents remain the recommended choice. A subagent is an agent with its own context window, tools and instructions under a coordinator. This guidance comes from Anthropic's October 22, 2026 article by Diane Sarkis on when to fold subagents into the main agent loop.